**Q: Did I miss a step during signup? I never got asked which plan level we wanted for the Claude API, yet we seem to have limits already.**

Nothing was skipped. Claude API limits are organized into levels called usage tiers, and an organization doesn't select the one it starts on. Placement happens automatically, which explains why limits were already in effect without anyone on your side making a choice. The starting tier isn't necessarily permanent either: an organization can move to a higher tier over time. To see what applies right now, look in the Claude Console at `https://platform.claude.com/spending/rate-limits` for the per-minute request and token maximums and at `https://platform.claude.com/spending/spend-limits` for the monthly cost maximum.